**Q: Am I right that `rfq-to-quote` has Claude read up on the CAD connector before it makes any call to Autodesk Fusion?**

Yes. At step 7, the design step, the `rfq-to-quote` skill in Anthropic's Claude for Manufacturing plugin tells Claude to load `../design-space-explore/reference/cad-adapter.md` before the first Fusion call. That reference file covers three kinds of call: creating a model from scratch, saving a model as new, and importing a STEP file. It also describes the connector behaviors that break those calls. As the path shows, the file sits in the `design-space-explore` directory's `reference` folder, not under `rfq-to-quote` itself.